Each reply from a veterinary clinic's booking bot on Claude Opus 5.6 is preceded by a long one-turn note listing open appointment slots. Because the note is big, the developer tries caching it, and the Messages API answers:

```text
messages.3.content.0: cache_control is not permitted on a turn-scoped system message (clear_at: 'next_user_message')
```

The note is a turn-scoped system message, a beta feature enabled by the `mid-conversation-system-clear-at-2026-08-21` header. Such a message stops rendering, or is cleared, once a later user message exists. A cleared message is never part of a cache key, so a breakpoint on one of its blocks could never match, and validation rejects it.

Remove `cache_control` from the note and put it on the last block of the user turn before it. The top-level automatic caching field behaves consistently with this: it skips turn-scoped messages when picking its breakpoint.